Itinerary planners at a river cruise operator use claude.ai through the company's Claude Enterprise organization. They'd like Claude to see lock schedules and berth bookings, which an in-house developer serves from a Model Context Protocol (MCP) server on the private office network. She is ready to do the technical work but doesn't know how to get the capability turned on.

The capability is MCP tunnels, a path from Claude to a private MCP server that needs no inbound firewall rules because its connections start inside the network. MCP tunnels are available in Claude Enterprise, and the organization gets access by asking its Anthropic account team. That conversation is her first step. The research preview request is a different process: it belongs to Claude Platform and covers apps and agents built with the Messages API or Managed Agents, which isn't what the planners use.